**Is there a lint-style command for Claude Code plugins that I can script against? Ideally one that treats warnings as failures.**

Use `claude plugin validate <path>`, which you run in your shell. It inspects the plugin's manifest (the `.claude-plugin/plugin.json` file) along with the frontmatter of every skill, agent, and command file. When it reports `Validation passed`, it exits with code `0`, so a script can test that status.

```bash
claude plugin validate ./my-first-plugin
```

To make warnings fail the check too, add `--strict`:

```bash
claude plugin validate ./my-first-plugin --strict
```

This command is also the first check to run when a change to your plugin doesn't show up in Claude Code.